A general counsel running a two-person department has standard wording for supplier questions but has never written any for insurance claims. He wants to know where to keep the wording he has, and what happens for the category he lacks.

The legal-response skill in Anthropic's Legal Productivity Plugin tells Claude to look for response templates in local settings, for example `legal.local.md` or a templates directory. When templates are configured, Claude is to load the one for the inquiry type and identify its required variables, such as recipient name, dates and specific details. That covers `/legal-response vendor`.

For `/legal-response insurance`, where nothing is configured, the skill gives Claude three instructions: tell him that no templates were found for this inquiry type, offer to help create one, and provide a reasonable default response structure based on the inquiry type.